Kwame is designing an internal form for a retail chain's help desk. Agents will use it to pull a person out of a group, and his first draft asks for the person's full name, department and team nickname. He wonders which values the backend really has to send.

The Remove RBAC Group Member endpoint in the Claude API, offered to Claude Enterprise organizations only, identifies its target through two path parameters, both strings. `rbac_group_id` is the ID of the RBAC Group, and `user_id` is the ID of the User being removed. They slot into the URL:

```
DELETE /v1/organizations/rbac_groups/{rbac_group_id}/members/{user_id}
```

The IDs look like `rbac_group_012rppKaSVsmTo6NqRDXQXNF` and `user_01WxYzAbCdEfGhJkMnPqRsTu`, so Kwame's backend has to turn the agent's selection into those two IDs. Groups provisioned by an identity provider (source type `"scim"`) cannot be changed this way.